**Q: We got a new CA on the first host of our Claude Enterprise MCP tunnel. Can I push the TLS files to both added Docker Compose hosts at once and let the proxy pick them up?**

Neither part works as planned. Update the added hosts one at a time, and don't count on the proxy noticing: a running proxy doesn't see a file that was replaced with `mv` or `install`.

On each added host in turn:

1. Copy `data/tls.crt` and `data/tls.key` from the first host.
2. Give both files owner `65532` and mode `0600`, and delete any transfer copy.
3. Create both containers again so that the new files load.

Then move to the next host. The same routine applies after every renewal of the server certificate, not only after a new certificate authority (CA).